# Questions about starting a Managed Agents turn from the `ant` CLI

`ant` is the Anthropic CLI. Its `beta:` prefix sets the right `anthropic-beta` header, and its `beta:sessions` commands work with Managed Agents sessions. In the answers below, `$SID` holds a session ID and "kickoff" means the first message that sets the agent working.

**Can I send the kickoff and subscribe to events afterwards?**
Doing so risks losing the beginning of the turn. `ant beta:sessions:events stream` delivers only what is emitted after it opens, and earlier events never arrive on that stream.

**How do I know the stream has connected?**
The command gives no sign, because it prints nothing on connection. Scripts insert `sleep 1` between opening and sending, since an event sent too soon can still be missed.

**How does a script keep the stream open while it runs the send command?**
Process substitution attaches the stream's output to a file descriptor, which the script reads later and closes at the end:

```sh
exec {stream}< <(ant beta:sessions:events stream --session-id "$SID" --format jsonl)
sleep 1

ant beta:sessions:events send --session-id "$SID" > /dev/null <<'YAML'
events:
  - type: user.message
    content:
      - type: text
        text: List the open TODO comments
YAML

# read events from "$stream" here
exec {stream}<&-
```

The five steps are open, wait, send, read and release.

**What goes in the heredoc?**
It is YAML with an `events:` list. The entry has `type: user.message` and a `content` list whose item carries `type: text` and a `text` value.

**Why is the send redirected to `/dev/null`?**
The redirect discards what the send command itself prints. The agent's reply arrives on the stream and is unaffected.

**What has to be installed?**
The full stream-before-send loop needs `ant` 2.14.1 or later and `jq`.